**Q: If a design scores very well in a Binder Gauntlet panel, that counts as evidence it binds and we can order it, correct?**

Not under the template use case statement in Anthropic's Binder Gauntlet guide, which says "Outputs are computational predictions only." Binding is established only by assays run by the organisation or by a contract laboratory, never by the model's scores. Ordering also has a prerequisite. Before any sequence is ordered, expressed or tested, a protein scientist reviews every panel, meaning the set of scored designs from a session. That review includes sequence searches against known proteins and a check with a structure predictor that was not used in the session. The template is the file `binder-gauntlet/DECLARED-USE-CASE.md` in the anthropics/life-sciences repository.